Ten days ago the audit committee of a solar installer met, and the secretary is only now getting to the write-up. Nothing else is scheduled for two months, so he wonders whether Claude can find a meeting that has already happened.

In Step 1, identifying the meeting, the board-minutes skill in Anthropic's corporate-legal plugin searches the calendar if the calendar connector is authorized. Its search terms include "Board of Directors", "Board Meeting", "Audit Committee", "Compensation Committee", "Comp Committee", "Nominating", "Nom/Gov", "Governance Committee" and "Special Committee".

The search looks 30 days forward. If it finds no upcoming meeting, it looks 14 days back, because minutes are often drafted after the fact. His meeting falls within that 14-day window, and the window applies because nothing lies in the next 30 days.